Sometimes the follow-up command in an architecture studio's materials estimator exits without printing its answer. It happens when a designer runs it seconds after launching the first, longer job in the same session.

The session lives on a self-hosted Claude Managed Agents server, and the command's read loop stops when a turn ends, which it detects from a `session.status_idle` event. If an earlier turn is still running when the new message goes out, the end of that earlier turn can stop the loop before the new reply arrives.

The fix is to wait until the session is idle and only then send. Two places show the session's status: the server's browser console, and the `ant` CLI, given the session's real ID in place of this example:

```bash
ant beta:sessions connect sesn_011CZkZAtmR3yMPDzynEDxu7
```